A developer building a helpdesk bot for a media company gets two questions about a role in the company's Claude Enterprise organization. What can the role do today, and when did it gain that ability? His plan was to snapshot the role every night and compare the copies.

The Compliance API answers each question in a different place. List Compliance Role Permissions returns the permissions currently granted to a role, which covers the present state.

History lives in the Activity Feed, another part of the Compliance API that can be filtered by activity type. To trace past role assignments and permission changes, he queries the role-based access control (RBAC) activity types. Examples are `rbac_role_assigned` and `rbac_role_permission_added`. The bot can then send "what is allowed now" to the permissions endpoint and "what changed" to the feed.